**The proof-draft step of `/math-proof:siege`**

The `siege` skill in the math-proof Claude Code plugin attacks one hard mathematics problem in rounds. A judge sub-agent poses questions, and worker sub-agents (called engines in the briefs) answer them. When the rounds end, the judge receives the DRAFT BRIEF, whose product is `DIR/proof.md`, where DIR is the run directory. That document has three required ingredients: the strongest route to the goal, meaning the most complete argument the attempt found, spelled out in full; a short note on every other route worth recording; and an honest statement of whatever is still a gap. The brief gives its reason in one line: "a clearly-marked gap is worth more than a papered-over one." The REFINE BRIEF, used for later revision passes, repeats the same principle.

The judge works from files. `DIR/problem.md` holds the problem, `DIR/notes.md` the judge's running notes, `DIR/summary.md` the running summary of everything the attempt established, and `DIR/ledger.md` the claims ledger. Worker results sit in `DIR/round{R}_q*.answer.md`, with their status recorded in `DIR/index.md`, and in `DIR/extra_q*.answer.md`. Reading starts with the problem, notes, summary, ledger and the final round's results. Those results are the newest answer files that the index marks answered and not DEGENERATE. Earlier files can be consulted by name.

Two cautions govern the reading. Where the index marks a query partial, the `DIR/…_q{k}.partial.md` file contains the unfinished, unverified notes of an engine that was cut off; it supplies leads, and nothing in it counts as established. The "=== END OF ANSWER … ===" line at the foot of each finished file is bookkeeping and carries no mathematics.